**Q: We're thinking of trimming a benefit in our handbook. Why does the employment-legal plugin treat that as riskier than other edits? It's our document.**

According to the `handbook-updates` skill in Anthropic's employment-legal plugin, a change that reduces something the old version promised is a risk because some states treat handbook policies as contractual. The skill says that reducing a benefit may need more than just updating the document. It names advance notice and consideration as things that may be needed, and it adds that in some cases the reduction can't be done retroactively. The skill raises this in its promise check, the fifth workflow step. The plugin's README describes every output as a draft for attorney review and not a legal conclusion, so a lawyer reviews, verifies and decides.